`"credentials": "omit"` is a field value on a download target, the entry that a Claude connector's MCP server adds to a tool result to say where a file can be fetched. It belongs to the experimental File Uploads and Downloads extension (`io.modelcontextprotocol/files`), which may have breaking changes. Claude can fetch a listed file whole. With `"omit"` on the target, it gains two more options: fetching the file in parts, and continuing from the point where an earlier request stopped.

```json
{
  "name": "q3-orders.csv",
  "mimeType": "text/csv",
  "size": 20971520,
  "url": "https://download.example.com/d/01JD3V9P4Q?sig=...",
  "credentials": "omit"
}
```